**Google Cloud (Anthropic managed): which APIs emit traces?**

*Claude Models on Google Cloud (Anthropic managed). Need OTel for agent sessions and Messages calls. Supported? Any model limits?*

Supported on both counts, with no model limits. OpenTelemetry (OTel) tracing is available on Claude Models on Google Cloud (Anthropic managed) for Messages API requests and for Managed Agents sessions, across all models. That gives it the same listed coverage as the Claude API and Claude Platform on AWS. Do confirm that your deployment really is the Anthropic managed one. A similarly named offering, Claude Models on Google Cloud (Google managed), lists OpenTelemetry support only for the Messages API, so the suffix in parentheses determines whether agent session tracing is listed for you.